Priya runs internal tooling at a logistics firm. Each month she copies figures about her organization's Claude activity into a spreadsheet by hand, and she wants a script to fetch them instead. The Anthropic TypeScript SDK has a beta resource for this, organization analytics, found at `client.beta.organization.analytics`.

The resource is regular, which makes it easy to script. It is divided into sub-resources such as `summaries`, `users`, `connectors`, `usage` and `cost`. Each sub-resource has exactly one method, `list({ ...params })`. That method sends a GET request to a path under `/v1/organizations/analytics/` and returns a page-cursor type, meaning a paged list of results whose type name ends in `PageCursor`.

```typescript
// client: Anthropic TypeScript SDK client; params: request parameters
const summaries = await client.beta.organization.analytics.summaries.list({ ...params });
const connectors = await client.beta.organization.analytics.connectors.list({ ...params });
```

These sub-resources have no `create`, `update` or `delete` methods.